Suppose the SPIRE workload `spiffe://prod.example.com/ns/inference/sa/worker` should call the Claude API as a particular service account, with `workspace:developer` scope and 600-second access tokens. The following body expresses that mapping:

```json
{
  "name": "spire-inference-worker",
  "issuer_id": "fdis_...",
  "match": {
    "subject_prefix": "spiffe://prod.example.com/ns/inference/sa/worker",
    "audience": "https://api.anthropic.com"
  },
  "target": {
    "type": "service_account",
    "service_account_id": "svac_..."
  },
  "workspace_id": "wrkspc_...",
  "oauth_scope": "workspace:developer",
  "token_lifetime_seconds": 600
}
```

The resource it defines is a Workload Identity Federation rule. Its ID starts with `fdrl_`, and the workload receives that ID through `ANTHROPIC_FEDERATION_RULE_ID`.